"Where is my coffee, and why was I charged again this month?" The message lands with Amara, who handles support for a roastery that sells monthly bags by mail. Answering means checking two other systems, one for the recurring order and one for the parcel.

Amara can use the Zapier for Customer Support plugin from the Claude marketplace. Besides working tickets, it looks up the customer's records in three outside tools: the customer's subscription in Recharge, their shipment in ShipStation, or their account in Vitally. For the coffee question, the Recharge subscription and the ShipStation shipment are the relevant lookups. The plugin reaches these tools through Zapier, and it can also draft a reply for Amara to approve.